Searching a mailbox, triaging an inbox, reading an entire thread, looking up free/busy times, and moving or flagging mail all reach past the open email or event. Claude for Outlook performs such mailbox-wide work through Microsoft Graph, so none of it functions until Microsoft Graph consent is granted. A single grant from an organization's administrator can cover all of its users.